Citable documents in client-side tool results are a Claude API capability that Anthropic launched on September 3, 2025. A client-side tool result is the output that a client-side tool sends back to Claude after a tool call. With this support, such a result can carry documents that Claude is able to cite.